Someone who wants to run Sequenzy email marketing from Claude can find a plugin for that purpose in the Claude marketplace. The listing credits the plugin to Sequenzy as its maker and marks it "Anthropic verified." Both the plugin and the company behind it go by the same name: the plugin is called Sequenzy.